Yuki is writing a plugin loader for an internal assistant. Plugins arrive partway through a conversation in several shapes, and she needs to know which ones she can hand to the running agent.

In the Anthropic TypeScript SDK, the tool runner's `BetaToolRunner.addTools()` method adds tools mid-run, and it requires `betas: ['inline-tools-2026-09-15']` on the runner. Like the `tools` parameter, it takes runnable tools (ones with a `run` function, such as those from `betaZodTool`) and raw tool definitions. Either way, the whole definition is sent to the model.

Two things are not accepted: a runnable toolset, such as a browser or computer toolset, and a raw definition of a toolset that the runner already has.

Plugins backed by an MCP server need one more step. An `mcp_toolset` definition also needs its server in `mcp_servers`, and `addTools()` doesn't change that parameter, so Yuki has to list the server there herself.